A golf club's administrator sees the same certificate entry on two pages in claude.ai: one for the tee-time assistant and one for the pro shop's stock assistant. The tee-time install had been given the pro shop's ID by mistake and is now fixed. Should he remove the entry from both pages?

No. The pages belong to Claude Enterprise MCP tunnels, and the entry is a certificate authority (CA). When clearing unused credentials after a domain or ID correction, a CA is revoked only on the wrong tunnel, here the pro shop's. The tee-time tunnel's entry stays.

Restraint applies on the pro shop's page as well: every token or CA that one of that tunnel's installs still uses must be kept. Revoking a CA makes requests fail immediately on any install still using it, until an Owner adds it again or it is replaced.